Ji-ho spends the whole day in a JetBrains editor, and his teammate Carla lives in VS Code. Both like working with Claude Code, yet both keep alt-tabbing to a terminal window to talk to it and then back again to read the code. Carla suspects that an in-editor version would be a weaker tool.

It is the same agent. Claude Code is available as a VS Code extension and as a JetBrains plugin, and each embeds the agent in the editor with the same model and the same features. Neither developer has to switch to the terminal. Installation is alike for both of them: open the editor's extension marketplace, search for "Claude Code", and hit install. They should be running in under a minute.